The beta header `managed-agents-2026-04-01` goes with webhooks in Claude Managed Agents, a feature offered in beta on two platforms: the Claude API and Claude Platform on AWS. The feature is not eligible for zero data retention (ZDR), with one exception for self-hosted Managed Agents under Legacy ZDR. Sessions are stateful resources, and their transcripts persist until you delete them.